**The small diff when a Python agent for Claude adopts a beta feature**

Expect few changed lines when a Python program with async tools (slow tool calls answered as running and completed later) takes on a beta feature and its beta header. The logic stays, because `status` and the wait tool exist on the beta side. `client.messages.create` becomes `client.beta.messages.create`, and annotations are renamed:

```python
from anthropic.types.beta import BetaMessageParam, BetaToolUnionParam

tools: list[BetaToolUnionParam] = [
    {"type": "wait_20261101", "name": "wait", "max_wait_seconds": 600},
]
messages: list[BetaMessageParam] = []
```

The remaining two names are `BetaToolResultBlockParam` and `BetaContentBlock`, also from `anthropic.types.beta`. Async tools without another beta feature need none of this.